**The `experimental-claude-tag-2026-10-21` beta header value**

`experimental-claude-tag-2026-10-21` is the beta header value of the Claude Tag API. That API is in beta, and only Claude Enterprise organizations can use it. Among other things, it has domain endpoints, which manage the entries in a Claude Tag Bundle that allow or block requests. Each call to those endpoints carries an Enterprise Admin API key along with the Claude Tag API headers.